"Claude for the legal industry" is an Anthropic article that announced a larger set of tools for legal professionals. It introduced 20+ new MCP connectors, which link Claude to the software the legal industry already relies on, along with 12 new plugins tailored to specific legal work and practice areas. An update later added to the article states that Claude for Legal now includes ready-to-use artifacts for legal work.